A data analyst, a finance systems administrator and a research lead all want the same kind of thing: reaching an outside system from Zoom chat. They differ in which system. The Zoom plugin for Claude, in Anthropic's knowledge-work-plugins repository, lists official Zoom Team Chat samples that cover each of them. The analyst, whose data is in Snowflake, can look at `zoom-teams-chat-snowflake-sample`, a Snowflake and Cortex integration. The administrator running Oracle ERP has `zoom-erp-chatbot-sample`, an Oracle ERP integration. The research lead, who wants a search bot, has `Zoom-Chat-Neural-Search-Assistant-Sample`, built with Cerebras and Exa. All three are filed under Team Chat & Chatbots and hosted under github.com/zoom.